Dynamic workflows are a Claude Code feature for orchestrating agents, described as a research preview in the June 30, 2026 article "Loop engineering: Getting started with loops." They can spawn hundreds of agents. For that reason the article recommends a pilot before any large run: try the workflow on a smaller slice of the work first and gauge how much usage it consumes.